A `confirm` callback for the Anthropic TypeScript SDK's beta browser toolset (`browser_toolset_20260801`) should show the approver `ctx.member`, the page and `ctx.input`, with every invisible character escaped, in `ctx.tabURL` too. The model may be relaying page content, and what the approver reads must be what runs. `JSON.stringify` leaves non-ASCII characters untouched, so escape all of them. `askUser` is how you ask a person.

```ts
const escape = (ch: string) => `\\u{${ch.codePointAt(0)!.toString(16)}}`;
const shown = (value: unknown) => JSON.stringify(value, null, 2).replace(/[^\n -~]/gu, escape);
const page = ctx.tabURL ? shown(ctx.tabURL) : 'an unknown page';
return askUser(`Allow ${ctx.member} on ${page}?\n${shown(ctx.input)}`);
```